Preparing a talk for his platform team, Anselm has to answer an expected question: why did long-running MCP calls change so much from the initial tasks design, when a gentler route must have existed?

One did exist. SEP-2663, the MCP Tasks Extension proposal (Final status, created 2026-04-27), describes an alternative proposal that handled the immediate result case individually. In that design, a server could return a regular result to a task-augmented request if tasks were supported and the client supported immediate task results. It looked like a better option at the time because it implied no breaking changes on top of the initial tasks specification.

SEP-2663 instead chose unsolicited tasks, where the server decides per request whether to return a task handle to a client that declared the extension, in addition to immediate results. Anselm's slide notes that the SEP is a historical record and that the current specification governs implementations.